To find out which model, which workspace, or which user or service account accounts for a share of token usage or cost, an organization can filter and group its reports by that attribute. Claude Console organizations have one further option, the API key, which Claude Enterprise organizations do not get. These filters and groupings belong to Anthropic's Usage and Cost Analytics API, currently in beta.